**Troubleshooting: Claude summaries that never seem good enough**

These entries draw on the August 2024 Claude Cookbook guide "Summarization with Claude".

**Symptom: The evaluation never reaches a perfect score.**
Check the target. A 100% accuracy figure is not the benchmark the guide uses. The question it poses is how Claude's results compare with what you could achieve doing this complex task yourself. For scale, in the guide's recorded run comparing Claude 3.5 Sonnet and Claude 3 Haiku on notional data, 3.5 Sonnet was named the best performer with a 66% pass rate across all evals.

**Symptom: Reviewers disagree about which summary is better.**
Disagreement is expected, since summary quality is very subjective. That does not make evaluation impossible. The guide maintains that workable methods exist and can leave you comfortable with the results. It combines automated metrics, regular expressions and task-specific criteria. ROUGE scores, a traditional automated measure, are useful but limited on coherence, factual accuracy and relevance.

**Symptom: Summaries open with introductory text or drift from what you wanted.**
Tighten the prompt. Make it clear and specific, and add a constraint like "don't preamble" to limit what the output contains.

**Symptom: The system was evaluated once and left alone.**
Evaluate and refine regularly. The check itself may need work too. In the guide's own results from Promptfoo, the evaluation tool it uses, a "contains" eval failed often, probably because some documents lacked the information required in the XML tags, and the suggested fix was to refine that eval.